Team sharing in Claude Code depends on how a session is signed in. A person on a Team or Enterprise plan who expects the sharing offer and does not see it should check whether the session uses their claude.ai login. Version 2.1.333, released on November 30, 2026, made that login the condition under which `/team-onboarding` offers team sharing.